**Our agent runs on `claude-sonnet-4-6` through Claude Platform on AWS. Can we deploy self-hosted workers for Managed Agents there, or must we upgrade first?**

No upgrade is required. `claude-sonnet-4-6` is a supported model, and self-hosted workers are available on Claude Platform on AWS as well as on the Claude API. Both platforms have the feature in beta, with the beta header `managed-agents-2026-04-01`.

The supported list is broad. It includes `claude-fable-5-2`, `claude-mythos-5-2`, `claude-opus-5-6`, `claude-sonnet-5-6`, and `claude-haiku-5-5`, along with others such as `claude-opus-4-8`, `claude-haiku-4-5-20251001`, and `claude-opus-4-5-20251101`. If you later move from `claude-sonnet-4-6` to `claude-sonnet-5-6`, self-hosted workers remain an option.